`authentication_error` with status `401` and the message `Authentication failed` is the Claude API's response when Workload Identity Federation fails to exchange a Microsoft Entra token for an Anthropic access token. The error is opaque, so it doesn't state the cause. Look up the deny reason on the Claude Console's authentication history page at `platform.claude.com/keys/workload-identity?tab=history`. Then decode the Entra-issued token and check the four most common Azure-side causes: issuer mismatch, token lifetime, audience mismatch and claim name mismatch.